MongoDB users who need to build search functionality may be working with full-text search through Atlas Search, semantic search through Vector Search, or Hybrid Search. Guidance on both implementing and optimizing all three comes from `mongodb-search-and-ai`, a skill that is part of the Claude marketplace plugin named MongoDB (Self-Managed MCP).